**Is there an example in anthropic-sdk-python of custom code added to a generated file the recommended way?**

The repository's CLAUDE.md names two: `AsyncWork.poller` and `AsyncWork.worker`, both in `resources/beta/environments/work.py`. They are whole hand-written methods placed after the methods that the code generator wrote. Their imports from `lib/`, the SDK's hand-written directory, sit inside the method body. CLAUDE.md offers them to illustrate that adding your own lines to a generated file, even a complete new method, is usually fine when new generator output is merged in, whereas altering lines the generator writes is likely to conflict.